**Q: Is tool runner streaming decided when I build the runner or when I iterate it? I jump between Claude SDKs and keep guessing wrong.**

That depends on the language. For the Claude SDK tool runner (beta), which runs tools automatically when Claude calls them, these five SDKs split into two groups.

Streaming is a creation parameter in two of them:

- Python: pass `stream=True` to `client.beta.messages.tool_runner(...)`.
- TypeScript: pass `stream: true` to `client.beta.messages.toolRunner({...})`.

In the other three, you create the runner with no stream parameter and then call a streaming method on it:

- C#: `runner.Streaming()`
- Java: `runner.streaming()`
- Ruby: `runner.each_streaming`

Go fits neither group, because it has its own constructor, `NewToolRunnerStreaming`, iterated with `runner.AllStreaming(ctx)`. PHP's tool runner doesn't currently stream, and Rust has no tool runner.